**`SELF_HOSTED_RUNNER_SKIP_AGENT_PROXY_CHECK` (Claude Code)**

`SELF_HOSTED_RUNNER_SKIP_AGENT_PROXY_CHECK` is for a Claude Code self-hosted runner that itself can't reach the self-hosted Agent Proxy or doesn't trust the proxy's listener certificate. Reopen direct Anthropic API access first, then set it on the runner:

```bash
export SELF_HOSTED_RUNNER_SKIP_AGENT_PROXY_CHECK=1
```

It is used in place of `--no-agent-proxy-session-tokens` or `SELF_HOSTED_RUNNER_NO_AGENT_PROXY_SESSION_TOKENS`. The runner registers directly, and it and its sessions hold tokens that also work without the proxy. If the variable is missing, each session fails the runner's proxy check.